While building a code review bot, a developer wants to give a live conversation one more tool. He sends an update that lists only the new tool, and the agent loses the tools that it had before.

Claude Managed Agents treats the `tools` and `mcp_servers` arrays passed to `sessions.update()` as full replacements. Nothing is merged, so the array that arrives becomes the session's whole set. A session here means one stateful interaction with an agent.

Appending a single tool takes three steps:

1. `GET` the session to read its current agent configuration.
2. Add the new entry to the existing array, leaving the other entries and their settings intact.
3. `POST` the modified array back.

The same routine holds for adding an MCP server to `mcp_servers`. The session has to be `idle` for the update, so a running one is interrupted first. In the Python SDK, the final step is `client.beta.sessions.update(session.id, agent={...})`.